Google Cloud supplied the infrastructure for Zapia, BrainLogic's Claude-powered AI assistant for Latin America. According to Anthropic's case study, the team used services like Cloud Run and Cloud Firestore to develop and scale the platform. Integrated observability and monitoring tools helped BrainLogic's lean engineering team maintain high performance as usage grew. Head of Engineering Juan Olloniego added, "Having Claude on Google Cloud makes it faster to call other APIs and services."